**Choosing which signing algorithm to accept from Claude sign-in**

When validating ID tokens from the sign-in with Claude beta, an app shouldn't allow every algorithm that the discovery document advertises. Two are listed there, but the app uses one, and outside of a switch from one to the other, that one is all it should accept. For an app whose setting was never changed, the algorithm is ES256. For an app switched in the Claude Console, it is RS256.